**How is the public URL of a tunneled MCP server put together? Do I choose the hostname somewhere?**

You choose its first label. In the Helm values for an MCP tunnel (research preview on Claude Platform), every key under `gateway.config.routes` becomes a subdomain of your tunnel domain, giving the pattern `https://<route>.<your-tunnel-domain>/<path>`.

```yaml
gateway:
  config:
    routes:
      docs: http://docs-mcp.internal:8080
      echo: http://hello-mcp:9000
```

Here `docs` is reached at `https://docs.<your-tunnel-domain>/<path>`. The `<path>` part comes from the upstream MCP server: it is whatever path that server serves at. For Anthropic's sample MCP server on the `echo` route, the full address is `https://echo.<your-tunnel-domain>/mcp`. That URL is what goes into a Managed Agent session or a Messages API request.